No evals exist yet for the grant-writing assistant that a wildlife charity's developer is prototyping. It will read program reports, outline proposals and revise drafts, and she has no data to tell her which Claude model to pick.

On Claude Platform, the starting point when you're unsure is Claude Opus 5.6, recommended for most workloads. It is built for complex projects such as long-running agentic coding and knowledge work, and proposal drafting is knowledge work. Its model ID is `claude-opus-5-6`, shown here with the Anthropic Python SDK:

```python
import anthropic

client = anthropic.Anthropic()
message = client.messages.create(
    model="claude-opus-5-6",
    max_tokens=1024,
    messages=[{"role": "user", "content": "Outline a proposal for a wetland restoration grant."}],
)
print(message.content)
```

One check applies first: any organization that uses zero data retention should read the data retention requirements before choosing Claude Opus 5.6.